**Listing workspaces by user profile in Java**

Narrowing a list of workspaces by user profile IDs became possible in the Anthropic Java SDK on 2026-12-07, through a filter named `user_profile_ids`. Organization skills analytics started to include a plugin ID that day, in the field `plugin_id`. Workspaces also gained an error code, `storage_capacity_reached`. The three additions were part of anthropic-sdk-java version 3.18.0.